**Triggering a reviewed action to test a gateway**

Asking Claude to fetch a web page, or to create a file outside the project folder, produces an action that Auto mode reviews. That request belongs in a fresh Claude Desktop Code session that runs locally rather than on an SSH host, uses a model supporting Auto mode, and has **Auto** as its permission mode. Record the UTC time before starting. A card with **Continue** should be answered by selecting **Continue**, because the result may not be written until then. A failed action or turn is no reason to stop; proceed to the diagnostic report export. This procedure is the Auto mode check test for LLM gateways.